**Questions and answers about the Code with Claude session "The Capability Curve"**

*Which event listed a session called "The Capability Curve"?*
Anthropic's Code with Claude event listed it, with a session page on claude.com.

*Whom did the description single out?*
It named "developers building on Claude" as the group for whom the session would draw out the meaning of rising model capability. Claude is Anthropic's AI model.

*What does the title refer to?*
The capability curve is the trend in how capable frontier models, the most advanced AI models, become over time. The session description referred to it simply as "the curve."

*What did the description assert about that trend?*
Its opening sentence read, "Frontier models are getting more capable, fast." That statement was the claim of the Code with Claude listing, and it served as the starting point for the session.

*What was the session described as covering?*
Two subjects were given. One looked ahead, at the direction in which the capability curve is heading. The other was the significance of that direction for developers whose work is built on Claude.

*Did the description itself give a forecast?*
It did not. The two lines announced that the session would cover where the curve is going, without stating a prediction or naming a particular model.